**Briefing: why Cove selected Claude**

**Background.** Cove builds a visual workspace in which users and an AI work together on cards. Before settling on Claude, the company evaluated various large language models (LLMs). The outcome was not assumed in advance. "We were initially uncertain if LLMs could support our ambitious product vision," said co-founder Stephen Chau.

**The technical demand.** Cove's vision required complex prompting. Andy Szybalski, co-founder and design lead, traced that complexity to the many commands the LLM needs for manipulating the workspace, such as creating cards, editing text and adding columns to tables. In his words, "We need to be very prescriptive about syntax in some places while requiring extreme creativity in others. Finding a model that excels at both was crucial."

**Test result.** According to the Cove customer case study on claude.com, Claude consistently outperformed alternatives throughout Cove's testing.

**Instruction following.** Mike Chu, co-founder and engineering lead, drew on his experience with many different models: "sometimes you reach a point where no matter how you phrase something, the model just stops listening and feels like it has a mind of its own." He contrasted this with Claude 3.5 Sonnet, which he said kept listening and followed instructions more reliably.

**Tone.** Chau singled out Claude's tone as important, because the product is conceived as a collaborator. "We think of Cove as your AI thought partner. In considering the best collaborative partnerships you've had, the tonality is a big part," he said.